**Where does the Claude for Manufacturing morning report get last week's numbers? Does it read the previous report?**

No, it never uses a prior report page. The `daily-production-report` skill in Anthropic's Claude for Manufacturing plugin takes the history for its week-over-week movers from one of two places. Inside Chain 3, the chain that runs the report overnight, the `morning-plant-pulse` skill hands over its stored day records. When `daily-production-report` runs alone, it compares only against the earlier production days that the exports in front of it cover, and the report says that those exports are the basis of the comparison.